A spreadsheet-cleanup agent runs on Claude Haiku 5.5 and has the advisor tool in its `tools` list for difficult merges. Hoping to change how both sides reason with one edit, the developer alters the request's `thinking` field and expects the advisor's behavior to follow.

On the Claude API, that field has a narrower reach. When the advisor tool is in `tools`, `thinking` applies to the executor only, which here is Claude Haiku 5.5 doing the cleanup. The advisor isn't configured by it.

```json
{"thinking": {"type": "disabled"}}
```

This setting turns thinking off for the executor and leaves the advisor untouched. Claude Haiku 5.5 accepts `"disabled"` at `low`, `medium` and `high` effort and returns a 400 error at `xhigh` or `max`.